`CLAUDE_CODE_DISABLE_NONSTREAMING_FALLBACK` turns off a Claude Code recovery step. By default, when a dropped, duplicated or damaged stream event arrives before anything in the response has completed, Claude Code re-sends the request without streaming. With the fallback off, the turn ends with an error instead: `API Error: Content block not found` for a dropped event, `API Error: Content block already closed` for a duplicated one, and `API Error: Stream event unreadable` or the parser's raw error for a damaged one.